**Calendar choices for the Common Room plugin**

*Q: Common Room plugin: which calendars?*

Two are named. The Common Room plugin, which is partner-built and lives in the anthropics/knowledge-work-plugins GitHub repository, refers to the user's calendar through a connector category whose placeholder is `~~calendar`. The included server for that category is Google Calendar, connected via MCP. Outlook / Microsoft 365 Calendar is listed as another option. The placeholder stands for whichever tool the user connects in the category, so either one can fill the role. A calendar is entirely optional for this plugin, whose primary data source is the Common Room MCP server.